A podcast producer once picked a ready-made theme in standalone Claude Design, then spent hours changing it to match his show's look. After his design systems moved to Claude, that one is missing, along with a blank one he never filled in.

Both absences are expected. When design systems move from standalone Claude Design (claude.ai/design) to Claude, empty ones aren't moved. Neither are design systems made from a built-in starter theme, and that holds even when they have been edited, so his hours of changes don't make it eligible.

He can still open the standalone version until it closes on December 14, 2026, and use the edited theme as a reference. If he starts a new design system in Claude to recreate the show's look, Claude creates it as an artifact.